**Where can I see all of our company's Claude organizations, and how do I pull an existing one in?**

*We have a Team plan, a Claude Platform org and a Claude Enterprise org that were set up separately. Can I add them all myself?*

Two of the three, if the domain condition is met. With centralized management (beta, Enterprise plans), your parent organization, which represents your company, has a console at admin.claude.com. Its Organizations page lists every child organization with its ID and type, for example Claude Enterprise, Claude Team, or Claude Platform.

To add an existing organization, select "Invite" under Merge organizations. Invites are self-serve for Claude Platform organizations and Team plans on one of your verified domains. A Claude Enterprise organization has to go through your account team. Claude Platform organizations bought through the AWS or Azure marketplace can't join a parent.